**What actually opens when I click the Claude side panel in Chrome now? It seems different.**

You are opening a Claude Cowork session. Anthropic announced the change in a changelog entry titled "The Claude in Chrome side panel is now a Cowork session," which says that opening the Claude in Chrome side panel puts you in a Cowork session. In practice, according to Anthropic, this means three things: what you do in the panel is saved to your history, your skills and connectors are available inside the browser, and the work can be continued in the Claude desktop, web, or mobile app. Whether you have the new panel depends on your plan, since at announcement it was available on Ultra, Max, and Team and still rolling out to Pro.